`data_refreshed_at` is the refresh timestamp in each response of the Usage and Cost Analytics API on Claude Platform (beta, header `analytics-usage-cost-2026-08-24`). It does not certify that a month is closed. In a report by project or project tag, a month can still be incomplete when this timestamp falls after the month's last day, and also when the rows add up to the total. The API has no fixed date on which a month becomes final, so later changes to a past month's rows are expected.